**Does the order of entries under `metrics` in `_state.json` matter, or is it just cosmetic?**

It decides the headline. The report for a `/claude-api build-eval` eval picks one headline metric, which the Summary tab, the lite report, the trajectory file and `--verify` all track. The rule is the first entry with `kind: "binary"`; if there is no binary entry, the first entry of the list is used.

So list the metric that you actually care about first in `.claude/hillclimb/<flow>/_state.json`, not a format check whose value never changes. Watch the binary rule too: a non-binary metric in first place still loses the headline to a `kind: "binary"` entry further down.